**Changing code execution versions without editing tool definitions**

Suppose a Claude API application uses programmatic tool calling, so that Claude calls its tools from code in a container, and the application switches its code execution tool from `code_execution_20260120` to `code_execution_20260521`. The caller strings on its tools can stay as they are, because either version satisfies a tool that names the other. This interchangeability is a property of the `allowed_callers` field, which accepts both strings. The pair of settings below is compatible:

```json
{"type": "code_execution_20260521", "name": "code_execution"}
```

```json
"allowed_callers": ["code_execution_20260120"]
```